# Decision guide: built in, extension or shared rule?

A developer adapting the reference merchant agent from Anthropic's anthropics/commerce-agents repository needs to know where each piece lives before changing it. The mechanisms in `commerce_common/` are shared, whereas the agent's prompt, tools, gates and executor are its own. The questions below sort common needs, following the commerce-merchant-operations skill in the commerce-builder plugin for Claude Code.

**Does a built-in component cover what the operator should see?** The agent comes with `present_metrics`, `present_digest`, `present_change_preview` and `present_suggestions`, all in `merchant_agent/enrichment.py` under `merchant-agent/core/`. For example, `present_change_preview` shows an earlier staged change again, and `present_metrics` joins each pick from the snapshot, a queried series, a campaign or a recorded analysis and drops the rest with a note.

**Is the display specific to one kind of business?** Then it belongs in an extension, which is how a vertical adds components of its own. Three in the repository's examples took this route: `present_event_pacing`, `present_occupancy_calendar` and `present_plan_mix`. The commerce-ui-tools skill is the place to read about extensions.

**Is the question about filtering, keeping or removing memories, or switching memory on?** These follow the shared rules. The write filter, retention, delete, purge and `enable_memory` all fall in this group, and the commerce-trust-safety skill is where the commerce-merchant-operations skill sends readers for them.